**Largest gaps to English on Global-MMLU**

Zero-shot Global-MMLU results show three languages furthest from each Claude model's own English score. As percentages of that English score:

- Yoruba: 87.0% on Claude Haiku 5.5, 95.0% on Claude Sonnet 5.6, 97.2% on Claude Opus 5.6 and 98.5% on Claude Fable 5.2.
- Swahili: 94.0%, 97.7%, 98.4% and 99.2% on the same four models.
- Bengali: 95.4%, 98.0%, 98.8% and 99.2%, in that order again.

These values compare languages within a model and do not rank models.